**A greyed-out model entry and organization settings**

For Claude Code users on the Anthropic API, one entry in `/model` became permanent on September 18, 2026, with version 2.1.277. From that release the entry was always listed, and seeing it greyed out had a single meaning, namely that the organization's settings had disabled it. The model handled this way was Fable.